The Claude Enterprise model router, called Auto, is designed to match the model to the task: complex work gets a more capable model, and simple work doesn't use more than it needs. Team members therefore don't have to choose a model for every chat. In its December 14, 2026 announcement, Anthropic explained the need by saying it isn't always clear which model to choose. It added that organizations managing cost with one default model or with limits on frontier models can keep employees from a more capable model when their work calls for one.